**The `Workflow` tool's immediate return in the TypeScript Agent SDK**

The `Workflow` tool in the TypeScript Agent SDK returns a `WorkflowOutput` object as soon as it accepts an invocation. That object does not contain the outcome of the workflow, which arrives later as a task completion. A launched status is also no proof that anything is running. When a workflow script fails its syntax check, the output still reports `status: "async_launched"`, but `error` is set and the script never runs. Check `error` first:

```typescript
function workflowStarted(output: WorkflowOutput): boolean {
  return output.error === undefined;
}
```